**When the server closes a tool call, does it also cancel the work my code is doing for that call?**

No, your code carries on running. In a Claude Managed Agents (beta) session with async tools, where tool calls run while the agent does other work, the server can close a call that your code is in the middle of, for instance at an interrupt. From then on, the server ignores the result you send for it. The signal to look for is the error result that the server writes for the call, so watch the stream for it; the server uses a `user.custom_tool_result` event when it closes a call. Self-hosted setups have one more wrinkle: a self-hosted worker can also still run the closed call.